**Q: My laptop's Claude Code sessions use Opus 5.6 on my Max plan, but my CI job runs Sonnet even though I generated its token from the same account. Did I break something?**

Nothing is broken. When Claude Code authenticates with a token created by `claude setup-token` on a machine that has no saved login, the default model is Sonnet 5.6. A CI runner is the typical example of such a machine. The Opus 5.6 default for Max accounts is what you see on your laptop.

If you want the CI job on a different model, choose one explicitly instead of relying on the default, for instance with the `--model` flag or the `ANTHROPIC_MODEL` environment variable.